`CLAUDE_CODE_OVERLOADED_RETRY_MAX_DELAY_MS` is an environment variable of Claude Code, Anthropic's agentic coding tool for the terminal. Version 2.1.323 changed the largest value that the variable accepts. The maximum had been 64000, and that release raised it to 300000. Set to its new ceiling, the variable reads:

```bash
CLAUDE_CODE_OVERLOADED_RETRY_MAX_DELAY_MS=300000
```

The change concerns the variable's maximum: 300000 is the upper limit from 2.1.323, where 64000 was the upper limit before.